**How Claude decides that a skill fits a request**

When a request arrives in Claude Code, Claude has to judge whether a given Agent Skill applies to it. That judgment rests on a single piece of text, up to 1,024 characters long, which the skill's author writes to say when the skill should be used. The text lives in the `description` field of the SKILL.md frontmatter. Every skill must have one, and its role in matching makes it the field that matters most.